Installation is done and sign-in succeeded, and now the developer of a houseplant-care app wants proof that a message really reaches Claude and comes back. The smallest possible round trip would do, ideally a single command typed into the terminal.

With the `ant` CLI installed and authenticated (for example through `ant auth login`), that round trip is a call to the Messages API, the Claude API endpoint that takes a message and returns the model's reply:

```bash
ant messages create \
  --model claude-opus-5-6 \
  --max-tokens 1024 \
  --message '{role: user, content: "Hello, Claude"}'
```

Three flags make up the request. `--model` selects `claude-opus-5-6`, `--max-tokens` is set to 1024, and `--message` carries one message with the role `user` and its content. The CLI builds the request body from these flags and prints the full API response object. Swapping the greeting for a question about watering ferns is her next test.